**Prefilling with `{` on Claude 3-era models**

Prefilling means supplying the beginning of Claude's response. Prefilling with the character `{` makes Claude skip the preamble, the introductory text before the actual content, and output JSON directly. The resulting response is more concise and easier for programs to parse. This description comes from the evaluation output in the Claude Cookbook's Retrieval Augmented Generation guide, published July 2, 2024 and written for Claude 3-era models.